**Worked example: calculating how long Claude Code waits for response headers**

A streaming request from Claude Code has two separate waits for response headers, one for the first attempt and one for the retry. Suppose a developer who is not on Amazon Bedrock uses these settings and sends a 320KB request body:

```bash
export CLAUDE_STREAM_FIRST_BYTE_TIMEOUT_MS=120000
export API_TIMEOUT_MS=1200000
```

*First attempt.* A value of 1 or more in `CLAUDE_STREAM_FIRST_BYTE_TIMEOUT_MS` is clamped to the range of 10 seconds to 30 minutes, and each 32KB of body adds a second. Two minutes is within range and 320KB adds ten seconds, giving 2 minutes 10 seconds. In a Claude apps gateway session, the deadline runs only if this variable is `1` or more; versions before v2.1.307 ignored it there.

*Retry.* The wait is `API_TIMEOUT_MS` minus one second, here 19 minutes 59 seconds, and just under 10 minutes by default. This length lets the retry outlast a proxy or gateway that withholds the response until generation is done. With `API_TIMEOUT_MS=0`, the retry would get 10 minutes plus ten seconds for the body, or the first attempt's wait if that were longer. Amazon Bedrock differs: the retry reuses the first deadline, and the `No response from API` error lists a single duration.

*Ceiling.* Neither wait may exceed a positive `API_TIMEOUT_MS` minus one second, and a positive value below 11 seconds switches the deadline off. Once headers arrive, the byte-level watchdog starts and stalled-stream rules take over.

*Older versions.* Before v2.1.261, both attempts shared one deadline and the error showed no durations. Before v2.1.242, an unanswered streaming request failed only after the full `API_TIMEOUT_MS`, 10 minutes by default.